**Quick check: once `web_search` has `allowed_domains` set in Claude Managed Agents, the agent's query goes only to those sites?**

No, the list filters results, not the query. In Managed Agents (beta), the search query still reaches the search provider whatever `allowed_domains` contains.

What the list controls is where results come from, so fill it with sites you trust to be accurate. Because search results include text from pages, it also limits which sites' text reaches the agent. A support agent with only `help.example.com` listed gets results from that host and its subdomains. Java and PHP name the setting `allowedDomains`, and C# and Go name it `AllowedDomains`.